**Listing and querying HubSpot records**

A request such as "open deals" cannot go straight to HubSpot's fetch-by-ID tool. Anthropic's small-business plugin routes it through `search_crm_objects` with filters, then uses `get_crm_objects`, which needs explicit IDs, if full records are wanted. For SQL-style questions, an unexplained "Missing required field" error means the call used free text or a parameter name other than `sql`. That query must follow HubSpot's dialect, with a single object type, no JOINs and `hs_object_id` as the id, after a call to `tool_guidance` and a check of property names through `search_properties`. The SQL tool is `query_crm_data`.